**Which headers does the Claude API's skill-version delete call accept?**

The beta Delete Skill Version endpoint (`DELETE /v1/skills/{skill_id}/versions/{version}`) lists three headers, all marked optional:

- `anthropic-version`, a string. The example requests set it to `2026-10-21`.
- `anthropic-beta`, an array of AnthropicBeta values.
- `anthropic-workspace-id`, a string. The Claude Platform on AWS example sends it with the workspace ID.

One beta value changes how the path is read: with the `skills-2025-10-02` beta header, `version` is a Unix epoch timestamp rather than a version ID. Credentials are sent in addition to these three headers, for example `Authorization: Bearer $ANTHROPIC_API_KEY` when calling `api.anthropic.com`.